# Design note: Claude Code commands for running work on our own machines

**Goal.** Host Claude Code cloud sessions on our infrastructure, and settle which command covers each related need.

**Runner.** `claude self-hosted-runner` starts a process that registers a machine or container with a self-hosted environment and then hosts Claude Code cloud sessions there. Every host needs Claude Code v2.1.224 or later. Operators begin with `claude self-hosted-runner setup`, a guided walkthrough. A deployed runner that misbehaves is diagnosed with `claude self-hosted-runner doctor`, and `claude self-hosted-runner orchestrator` spawns on-demand runners.

**Credentials for session requests.** A self-hosted Agent Proxy adds saved credentials to requests that come from sessions in the self-hosted environment. It is managed with `claude self-hosted-agent-proxy`. Three constraints shape the plan: it runs on Linux only, it is in public beta, and it should be used with Claude Code v2.1.352 or later.

```bash
claude self-hosted-agent-proxy download   # fetch the pinned proxy version
claude self-hosted-agent-proxy run        # start it
claude self-hosted-agent-proxy status     # show whether it is ready
claude self-hosted-agent-proxy doctor     # check its health
```

**Scripts and CI.** These jobs get a long-lived OAuth token from `claude setup-token`. The command prints the token in the terminal and does not save it, so the operator has to capture it at that moment.

**A separate need.** A developer who wants to steer Claude Code from claude.ai or the Claude app uses Remote Control: `claude remote-control --name "My Project"`, or the alias `claude rc`. It runs in server mode with no local interactive session, and the sessions it served can be brought back after the server stops.